Finding a project and reading what it holds are jobs covered by several tools in the xTiles plugin from the Claude marketplace. Projects are found with `xtiles_list_projects` or `xtiles_search_projects` and read with `xtiles_get_project_content`. Views have two reading tools, `xtiles_get_view_content` and `xtiles_get_view_content_with_project`. A collection is read with `xtiles_get_collection_content`, a planner with `xtiles_get_planner_content`, and the layout of a page with `xtiles_get_page_layout`.